**Decision guide: link to a resource or embed it in an MCP tool result**

A Model Context Protocol (MCP) tool that wants to hand back extra context, such as a source file, has two resource-based options among the item types of the result's `content` field. In specification version 2026-07-28 those types are `text`, `image`, `audio`, `resource_link` and `resource`; the last two are compared here, and both are optional (MAY) features.

**Choose `resource_link` when a pointer is enough.** The item supplies a URI, and the client can fetch it or subscribe to it:

```json
{
  "type": "resource_link",
  "uri": "file:///project/src/main.rs",
  "name": "main.rs",
  "description": "Primary application entry point",
  "mimeType": "text/x-rust"
}
```

A linked resource is not guaranteed to show up when the client sends a `resources/list` request, so a client cannot count on finding it there.

**Choose `resource` when the data itself should travel in the result.** The item nests a `resource` object that is identified by a suitable URI scheme and holds the content. A server that embeds resources SHOULD implement the `resources` capability.

```json
{
  "type": "resource",
  "resource": {
    "uri": "file:///project/src/main.rs",
    "mimeType": "text/x-rust",
    "text": "fn main() {\n    println!(\"Hello world!\");\n}"
  },
  "annotations": {
    "audience": ["user", "assistant"],
    "priority": 0.7,
    "lastModified": "2025-05-03T14:30:00Z"
  }
}
```

**Annotations do not decide the choice.** The `annotations` object in the second example describes audience, priority and modification time. It is optional, and it is available on links, embedded resources, text, images and audio alike, in the format that resources and prompts already use.